Wei maintains a prototype repository and committed a Claude Code setting meant to start everyone's sessions in a looser permission mode. Neither he nor his colleagues get that mode.

The setting is `permissions.defaultMode`. Two of its values, `auto` and `bypassPermissions`, don't take effect from shared project settings (`.claude/settings.json`) or project local settings (`.claude/settings.local.json`). There are three places that work:

* user settings, `~/.claude/settings.json`, for one person across projects on that machine
* managed settings, deployed by an organization
* the `--permission-mode` flag, for one session

Version matters for older setups. Before Claude Code v2.1.257, `bypassPermissions` took effect from any file, so a repository that relied on it then no longer gets that mode from its project files. Wei moves the value to his own user file, and each colleague who wants it does the same.